Medical, drug, professional, lab and devices rates each have a tool named after them in one Claude plugin for healthcare pricing data: `analyze_medical_rates`, `analyze_drug_rates`, `analyze_professional_rates`, `analyze_lab_rates` and `analyze_devices_rates`. A sixth tool, `explore_knowledge_graph`, completes the set. Together these six make up the tool list of Turquoise, the Claude Marketplace plugin for querying Turquoise Health's proprietary data.